A hobbyist named Cormac wants clients to reuse his recipe server's resource list for five minutes. He writes `300` into the response and finds that the list goes stale almost instantly.

The unit is the cause. In Model Context Protocol (MCP) proposal SEP-2549 (created 2026-04-09, Final), `ttlMs` is measured in milliseconds, so `300` is less than a third of a second. Five minutes is written like this among the fields of the `resources/list` result:

```json
{ "ttlMs": 300000, "cacheScope": "public" }
```

`ttlMs` is a hint from the server about how long the client MAY cache the response before re-fetching. Its minimum is 0, and its semantics are analogous to HTTP `Cache-Control` `max-age`. As a hint, it permits caching without forcing it. The current MCP specification and its changelog override the proposal wherever the protocol has since changed.